A developer building a price-monitoring service for used camera gear needs Claude's page fetches to skip the cache. Her workaround was to append random query strings to URLs.

The web fetch tool on the Claude API has a cache-bypass option, added in `web_fetch_20260309`. Web search and web fetch versions are capability-keyed: old and new versions are all current, and the choice depends on whether the new capability is needed.

- `web_search_20260209` and `web_fetch_20260209` add dynamic content filtering over their predecessors.
- `web_fetch_20260309` adds the cache-bypass option.
- `web_search_20260318` and `web_fetch_20260318` add response-inclusion control.

She sets the fetch tool's `type` in the `tools` array to `web_fetch_20260309`. Another service of hers that needs none of these additions can remain on its earlier version. Both tools run on Anthropic's infrastructure and need no beta header.